A travel agency deploys the link between Claude and its itinerary service through Argo CD, under a custom name chosen by the platform team. The developer renewing the server certificate finds commands only for Helm and Docker Compose, with a name in the Helm ones that isn't hers.

Simple rules map the renewal steps for an MCP tunnel in Claude Enterprise with your own certificates, unless a step says otherwise. Installs managed by Argo CD or `kubectl apply`, including Kustomize, follow the Helm instructions wherever their tool has none of its own. Helm commands use `values.yaml` and the name `mcp-tunnel`. An install with another install name uses that name in place of `mcp-tunnel` in each of its steps and commands.

So she follows the Helm step of updating the `tunnel-tls` Secret. Where a command begins with `kubectl -n mcp-tunnel`, she puts her install's name after `-n`.